A developer adapting an agent for her bank notices that the firm's slide on industry size has fewer boxes than a generic checklist expects. She wonders which one should win.

The firm's slide wins. The Content Mapping Reference in the pitch-deck skill of Anthropic's Pitch Agent plugin, in the anthropics/financial-services repository, lists data requirements for common slide types such as market definition slides and market sizing/TAM (total addressable market) slides. It presents these as typical requirements only and adds a caution: "Your specific template may vary—always follow the template's actual structure." The lists describe what such slides usually need, but when her bank's template differs from them, its actual layout is what gets followed.